**Finite retention changes what a compacted history shows**

In an organization with a finite retention period, a compacted conversation may be only partly visible in a Compliance API local session transcript (Claude Enterprise). If the history that the client sent after compaction, or after another rewrite, contains assistant messages, the transcript holds it back through the last of them, then shows the user messages after that point and the remainder of the session. Otherwise the rewritten content is shown directly. The rewrite point, and the withholding when it happens, are each noted by a message of provenance type `synthetic_marker`.